Three outcomes are possible when Claude for Legal triages a processing activity: it needs a Privacy Impact Assessment (PIA), it needs a mandatory GDPR Data Protection Impact Assessment (DPIA), or it can go ahead. The agent that picks among them is Privacy Triager, run with `/privacy-legal:use-case-triage`. Producing a house-format PIA for a new feature or activity is a separate task, done with `/privacy-legal:pia-generation` by the PIA Generator agent. Anthropic's `privacy-legal` plugin holds both, and a lawyer reviews their results before relying on them.